Medallion CTO Armaan Sarkar pointed to three things that made the company comfortable rolling out Claude Tag, the beta product that brings Claude into Slack. The first was picking the right workstreams free of protected health information (PHI). The second was expert review, and the third was automated validation. His view is reported in Anthropic's September 14, 2026 article, which notes that Claude Tag wasn't yet covered by Anthropic's Business Associate Agreement.